Where should the retry run when a safety classifier on some Claude models refuses a request? If the Claude API itself should try a fallback model within the same call and send back a single response, the feature is server-side fallback. If the retry should happen in an Anthropic SDK, through middleware that works from fallback models you have listed, the feature is client-side fallback.